**I'm short on time tonight. Could I skip the reading and have the claude-for-legal cold-call skill just tell me the holding?**

The skill is written to rule out both halves of that plan. `cold-call-prep`, part of the Law Student plugin in Anthropic's claude-for-legal repository, says that it does not replace reading the case: "If you haven't read it, the skill can't help you — questions require text you've absorbed." It also says that it does not give you the case's holding without asking you first. The skill calls this the drill-me pattern and sums it up as "I ask, you answer." In practice, Claude is instructed to put the question to you and wait for your attempt.